**How to stop work in a Claude Managed Agents multiagent session (Python)**

A multiagent session in Managed Agents (beta; the SDK sets the `managed-agents-2026-04-01` header automatically) contains a primary thread for the coordinator agent and child threads for the subagents it delegates to. The `user.interrupt` event stops work, and its scope depends on one field.

*Stop everything.* Send the event with no `session_thread_id`. Every thread that has not been archived is interrupted, the primary among them. This form is not a way to halt only the coordinator.

```python
client.beta.sessions.events.send(
    session.id, events=[{"type": "user.interrupt"}]
)
```

*Stop one subagent.* Add the `session_thread_id` of the thread you want to halt. Here `thread_id` holds that child thread's ID.

```python
client.beta.sessions.events.send(
    session.id,
    events=[{"type": "user.interrupt", "session_thread_id": thread_id}],
)
```

*Check the target's state first.* If the thread is already idle with stop reason `end_turn` or `budget_reached`, the interrupt does nothing. If the thread has terminated, naming it produces a 400 error, so code that loops over stored thread IDs should skip terminated ones or handle that error.

*Archive afterward if you are finished with the thread.* Archiving needs an idle thread. A running thread has to be interrupted before it can be archived. A thread stopped at `requires_action`, waiting on a pending tool call, already counts as idle and can be archived with no interrupt. Threads that belong to a dynamic workflow run, the mechanism for work with many pieces, are the exception: they cannot be archived until the run is no longer open.